**`PostToolUseHookInput` in the Python Agent SDK**

`PostToolUseHookInput` describes what a hook callback receives for `PostToolUse` events, which the Python Agent SDK (`claude-agent-sdk`) calls after a tool call succeeds. `tool_name` names the tool that was executed, and `tool_input` holds the input parameters that were used. `tool_response`, typed `Any`, is the response from the tool execution. `tool_use_id` is the unique identifier for this tool use.

```python
class PostToolUseHookInput(BaseHookInput):
    hook_event_name: Literal["PostToolUse"]
    tool_name: str
    tool_input: dict[str, Any]
    tool_response: Any
    tool_use_id: str
    duration_ms: NotRequired[int]
    agent_id: NotRequired[str]
    agent_type: NotRequired[str]
```